**The async job is finished, so I removed its tool from `tools` to keep Claude from running it again. Now I get a 400. Why?**

The Claude API needs that definition to stay. When a tool has had an async call (one you answered with a running result and completed later), its definition must appear in every later request of the conversation. The call having ended doesn't lift the requirement, and a request that lacks the definition returns a 400 error.

Restore the tool's definition to clear the error. For your actual goal of stopping Claude from calling the tool again, use mid-conversation tool changes instead of deleting the definition from the request.